Planning a tool that retires finished course-design projects across five campuses, a developer at a school trust asks whether one key can serve all five Claude organizations. For projects in the new projects experience, the answer from Claude's Compliance API depends on where and when the key was created:

- A Compliance Access Key created in claude.ai after June 2026 deletes such projects only in the organization it was created in.
- Keys created at admin.claude.com, and most older keys that work across all organizations, can delete them in any organization under the parent organization.

The developer can therefore use a key from admin.claude.com or keep one claude.ai key per campus, each with `delete:compliance_user_data`. Even a wide key can be refused by an organization's compliance settings: a 403 with `organization_requires_own_api_key` calls for a key covering only that organization.